An AWS administrator gets a ticket from a development team: their agent needs to keep conversation transcripts in a bucket. He doesn't want to grant blanket S3 access, and he also wants old objects to age out without a hand-written script.

The team uses the reference S3 adapter for `SessionStore` from the Claude Agent SDK for TypeScript examples. A `SessionStore` saves and loads session transcripts, and this one writes them to S3 as JSONL part files. It requires four IAM actions on the bucket or prefix:

- `s3:PutObject`
- `s3:GetObject`
- `s3:ListBucket`
- `s3:DeleteObject`

For aging out data, S3 lifecycle policies are the suggested approach. Something of the kind is needed because the SDK never deletes from a store unless the application calls `deleteSession()` with `delete()` implemented. The adapter is a reference implementation and is not maintained as production code.